**I'm writing instructions for an AI coding assistant that sets up Claude Managed Agents. Can I just have it always pass `--yes` to `ant apply`?**

Don't make it automatic. With no terminal attached, as in a coding agent's shell, `ant apply` prints the plan and exits, and it applies only when `--yes` is passed. That flag stands for the user's approval, not the assistant's.

Instruct the assistant to run `ant apply --dry-run -v` on the files it wrote, show the user that plan, and add `--yes` only after the user says to go ahead. If the plan would create or change anything the assistant didn't write, it should stop and ask. It should never add `--force` or `--prune` on its own.